**The value `2026-10-21` in a role permissions request**

`2026-10-21` is the version value that appears in the curl example for listing an RBAC (role-based access control) Role's permissions through the Claude API, a call that only Claude Enterprise organizations can make. The example passes the date-shaped string in a request header:

```bash
-H 'anthropic-version: 2026-10-21'
```

That header is named `anthropic-version`. On the List RBAC Role Permissions endpoint, `GET /v1/organizations/rbac_roles/{rbac_role_id}/permissions`, it is marked optional rather than required.